**Describing agents, skills and commands in claude-for-legal**

All three kinds of prompt file in `claude-for-legal` must carry a `description` in their frontmatter: skills at `skills/<name>/SKILL.md`, commands at `commands/*.md`, and agents at `agents/*.md`. Agents alone have a second mandatory field, `name`. Contributors with a long description do not have to squeeze it onto one line, because `>` block scalars are fine for multi-line text. The tool that reads those scalars correctly during validation is `claude plugin validate`.